**Q: I was browsing Anthropic's knowledge-work-plugins repository on GitHub and saw a skill called compose-outreach under the Common Room plugin. What does it do, and how do I set it off?**

A: The compose-outreach skill belongs to the partner-built Common Room plugin, which connects Claude to Common Room's MCP server. It generates personalized outreach messages from Common Room signals, and it enrolls the contact in a sequence when the seller wants to send. You trigger it with ordinary requests. Its listed examples are "draft outreach to [person]", "write an email to [name]", "compose a message for [contact]", "enroll [person] in [sequence]", "send this" and "add them to a sequence", and its description also covers any other outreach drafting request.